**Q: Minimal config for Claude Code in a dev container? What file, what goes in it?**

Save this in your repository as `.devcontainer/devcontainer.json`:

```json
{
  "image": "mcr.microsoft.com/devcontainers/base:ubuntu",
  "features": {
    "ghcr.io/anthropics/devcontainer-features/claude-code:1.0": {}
  }
}
```

The `features` entry pulls in the Claude Code Dev Container Feature, which installs Claude Code into the container. If the repository already has a `devcontainer.json`, keep it and add only the `features` block.

The `image` line is there as an example. Replace it with your project's base image, or remove it if your existing file uses a Dockerfile. Rebuild the container afterwards, for example with **Dev Containers: Rebuild Container** in the VS Code Command Palette.